**We're turning on file checks. New route? New signature code?**

Neither. With Inference hooks (Claude Enterprise only), Anthropic sends prompt frames, tool call frames and file frames to one endpoint on your AI security server, using the same headers and signature. Branch on the body's `type`: `"tool_call"` marks Claude's tool calls, and `"file"` marks an upload.

The bodies differ. A tool call frame has the same top-level fields as a prompt frame. A file frame has a `file` object and lacks both `messages` and `model`, so code that reads those keys unconditionally will break. In Python:

```python
if frame["type"] == "file":
    upload = frame["file"]
elif frame["type"] == "tool_call":
    latest = frame["messages"][-1]
```

File checks are in beta and need **Check files** on.